**Q: I remember agent view rows in Claude Code showing raw tool calls or a `done/total` counter, and later getting chopped at 64 columns. What does the summary show now?**

Two releases changed it. In Claude Code v2.1.205, row summaries began showing the session's own one-line report, truncated at 64 columns, instead of a raw tool invocation or a `done/total` count. Rows grouped by directory also began opening with a colored state word.

The 64-column limit went away in v2.1.206, when summaries began filling the row's remaining width and truncating only at the terminal's right edge. A wider terminal therefore shows more of each report. Agent view, opened with `claude agents`, lists your background sessions and is in research preview.